A remote guitar student switches on his camera, yet nothing appears on the teacher's screen. The engineer behind the Vue lesson app has written no code that reacts to other people's cameras.

In the Vue 3 example from the Zoom plugin for Claude (anthropics/knowledge-work-plugins), the Zoom Video SDK client listens for `peer-video-state-change` with `zmClient.on('peer-video-state-change', handleVideoChange)`. The payload carries an `action` and a `userId`. When `action === 'Start'`, the handler attaches that user's video at `VideoQuality.Video_360P` and appends the returned element to the video container. For any other action it detaches the video. The `stream` and `videoContainer` refs hold the media stream and the container element.

```typescript
const handleVideoChange = async (payload: { action: string; userId: number }) => {
  if (!stream.value || !videoContainer.value) return;

  if (payload.action === 'Start') {
    const element = await stream.value.attachVideo(
      payload.userId,
      VideoQuality.Video_360P
    );
    videoContainer.value.appendChild(element);
  } else {
    await stream.value.detachVideo(payload.userId);
  }
};
```